**What permission does it take to turn an ID from a Compliance API activity into a readable document title, and does it always work?**

You need a Compliance Access Key with the `read:compliance_user_data` scope. Activity Feed entries about files, project documents and artifacts don't carry names or titles, so take the activity's `claude_file_*`, `claude_proj_doc_*` or `claude_artifact_version_*` ID and pass it to the matching metadata endpoint for files and artifacts. The lookup fails in two situations. Once the file, document or artifact has been deleted, its name or title can no longer be retrieved, and an activity that has no such ID gives you nothing to look up.